**Q: I've written plenty of JQL. How would I query unassigned issues or the current sprint in Canopy's filter language?**

The Canopy build plan in Anthropic's archived `anthropics/riv2025-long-horizon-coding-agent-demo` repository specifies a JQL-like filter syntax with two special values for those cases: `EMPTY` means unassigned and `ACTIVE` means the current sprint. Fields such as `project`, `type`, `status`, `priority`, `assignee`, `sprint`, `epic` and `labels` are matched with `=`, while `~` performs full-text search. Relative dates, absolute dates and numeric comparisons are also supported. These examples come from the plan:

```
assignee = EMPTY
sprint = ACTIVE
status = "In Progress"
text ~ "search term"
created >= -7d
due < 2024-01-15
storyPoints > 5
```